Jonas, a designer, has Claude Code build artifacts that use large image files. His 25 MiB product render was too big to upload as an asset, so he wrote a small script that compresses everything to under 20 MiB first.

For a file of that size the script is no longer needed. Claude Code 2.1.333 (November 30, 2026) improved Artifact tool asset uploads to accept files of up to 32 MiB, up from 20 MiB. The figure is the size of a file, so the 25 MiB render fits as it is. A 40 MiB file still exceeds the limit and has to be reduced to 32 MiB or less. Jonas checks `claude --version` to confirm that he has 2.1.333 or later before retiring the compression step.